**Running the Multi-Agent Research System demo**

The Multi-Agent Research System, the Python `research-agent` demo in `anthropics/claude-agent-sdk-demos`, starts with three commands. The first installs dependencies, the second sets the `ANTHROPIC_API_KEY` environment variable, and the third launches the agent.

```bash
# Install dependencies
uv sync

# Set your API key
export ANTHROPIC_API_KEY="your-api-key"

# Run the agent
uv run python research_agent/agent.py
```

Once the agent is running, you type a request, for example "Research quantum computing developments in 2025".